Every trip booked through a small travel agency's Rust backend ends with a generated itinerary PDF, built entirely in memory. So that Claude can check it, the code writes the bytes to a scratch folder, uploads from that path and deletes the scratch copy, and leftovers pile up whenever a job crashes midway.

The scratch folder can go. The Files API in the Anthropic Rust SDK accepts uploads straight from memory through `Upload::from_bytes`, which takes two arguments: the bytes and a filename. The content type is set with the same `content_type()` call that follows `Upload::from_path` for files on disk.

```rust
use anthropic::Upload;

let upload = Upload::from_bytes(bytes, "itinerary.pdf").content_type("application/pdf");
let file = client.files().upload(upload).await?;
```

Here `bytes` holds the generated PDF. From this point the flow matches a disk upload: `client.files().upload(...)` returns `file`, and `file.id` identifies it in messages. The Files API needs no beta header.